# Worked example: dating the rows of an old evaluation spreadsheet

A researcher opens a comparison of Claude models in December 2026 and wants to know which rows can be rerun, and when each model stopped being callable on the Claude API. A retired model rejects requests, while a deprecated one still answers but is no longer recommended.

| Rows in the spreadsheet | Notice given | Retired |
| --- | --- | --- |
| `claude-2.0`, `claude-2.1`, `claude-3-sonnet-20240229` | January 21, 2025 | July 21, 2025 |
| `claude-3-7-sonnet-20250219` | October 28, 2025 | February 19, 2026 |
| `claude-3-5-haiku-20241022` | December 19, 2025 | February 19, 2026 |
| `claude-3-haiku-20240307` | February 19, 2026 | April 20, 2026 |
| `claude-opus-4-20250514`, `claude-sonnet-4-20250514` | April 14, 2026 | June 15, 2026 |
| `claude-opus-4-1-20250805` | June 5, 2026 | August 5, 2026 |
| `claude-sonnet-4-5-20250929` | September 30, 2026 | November 30, 2026 |

**Checking a suspicious entry.** One cell claims a Claude Sonnet 3.7 result from the Claude API in March 2026. That can't be right, because Claude Sonnet 3.7 and Claude Haiku 3.5 both retired on February 19, 2026. A Claude Haiku 3 result from March is plausible, since that model was only deprecated on February 19.

**Checking a second entry.** A July 2026 run lists Claude Opus 4.1 but omits Claude Opus 4 and Claude Sonnet 4. This fits: the latter two retired together in June, and Opus 4.1 followed a separate schedule.

**What can be rerun.** None of the rows works on the Claude API. Claude Sonnet 4.5's retirement covered Anthropic-operated platforms, and the model remained on partner-operated Amazon Bedrock (`bedrock-runtime`) with deprecated status. For the other models, the researcher would consult each partner platform's own model table.